`config.py` is the Python file that defines the starting agent of a breakout, an agent scenario in Anthropic's agent-sdk-workshop repository. The author fills in five values:

```python
AGENT_NAME = "My Agent"

TOOL_CATEGORIES = [
    "knowledge",  # pick from COMPONENTS.md
]

SUBAGENTS = [
    "researcher",
]

SYSTEM_PROMPT = """You are a ..."""

DEFAULT_TASK = "The test prompt attendees will run first"
```

`TOOL_CATEGORIES` and `SUBAGENTS` are lists, and the tool categories are chosen from COMPONENTS.md. `DEFAULT_TASK` holds the test prompt that attendees run first.